None of the offered cost limits may match what a user has in mind, and it is tempting for an agent to cover that case with an extra "Other" entry. The entry is unnecessary when the question goes through the `AskUserQuestion` tool, which appends a free-text option automatically. The claude-api skill's latency workflow tells agents not to add "Other" to their own lists for this reason.